No Claude API key has to be copied to the host of a self-hosted worker that returns custom tool results in Claude Managed Agents (beta). A different credential grants permission to post `user.custom_tool_result` events: the environment key. With the Python SDK, read it from `ANTHROPIC_ENVIRONMENT_KEY` and build the client from it.

```python
environment_key = os.environ["ANTHROPIC_ENVIRONMENT_KEY"]
async with AsyncAnthropic(auth_token=environment_key) as client:
    ...
```

One platform differs. Workers on Claude Models on Google Cloud (Anthropic managed) are self-written and authenticate with Google Cloud credentials, not the environment key.